A developer who locks in the fastest model and a stripped-down prompt on day one might never learn how good Claude's results on the task could be. The safer path is to leave the model and prompt unconstrained until a prompt works well. Changing to a faster model, trimming prompt and output tokens, and streaming responses come afterward. Those later steps are the latency reduction strategies for a Claude application.